Knowing that a connector exists in a Slack workspace is different from being able to use it, and Claude's oncall notes keep the two apart. Connectors present in the workspace get written down in a list, which is read as "a record of what exists, not access it has." That list is the tools list of the oncall memory, the workspace-wide notes maintained under the claude-tag-oncall plugin from the anthropics/claude-tag-plugins repository.